**Postmortem: a screenshot cleanup job that invalidated Claude's thinking**

*Background.* Our UI-testing agent calls the Claude API on Claude Opus 5.6, a model with preserved thinking. Its screenshot tool returns images inside `tool_result` blocks. After some tool rounds, the agent also sends a one-turn reminder: a system message with `clear_at: "next_user_message"`, under the beta header `mid-conversation-system-clear-at-2026-08-21`.

*What happened.* To slim down long sessions, we added a job that ran before each request. It re-encoded old screenshots at a lower resolution, blanked the oldest tool results, and deleted reminders that had already cleared. Staging runs with `prefix_mismatch_behavior` set to `"error"`, and long sessions there started to get 400 errors from the prefix check, which detects changes to content sent before a thinking block.

*Causes.*

1. Clearing, shortening, or re-encoding something already sent makes the thinking after it invalid. Both the re-encoded images and the blanked results did this.
2. We assumed a cleared reminder was safe to drop. The API clears it at the next user message, even one containing only `tool_result` blocks, and Claude stops reading it. It still has to stay in `messages`, because removing or rewording it invalidates the thinking that follows. The exception is a reminder that holds something that must be removed, and ours held nothing of the kind.

*Fixes.*

- The screenshot tool now downscales each image before its first send, and long text results are shortened at the same point.
- Old tool results are cleared by context editing. Requests include `context_management` with an edit of type `clear_tool_uses_20250919` and the beta header `context-management-2025-06-27`. This also clears images inside those results.
- Reminders are stored and resent word for word, whether cleared or not.